The team behind a legal-drafting tool tries to disconnect a customer and gets a `404`, although the customer's record is visible in the Claude Console. They suspect a mistyped ID, but the ID matches.

In Linked billing, part of Claude Platform OAuth (beta), each customer has a user profile, and the unlink endpoint returns `404` in two cases: the profile doesn't exist, or the beta header is missing. The status check, `GET /v1/user_profiles/{id}`, reports a missing beta header as `400` and uses `404` for a nonexistent profile. With the profile confirmed, the header is the remaining cause. This cURL request includes it, with the operator service account's access token in `ANTHROPIC_AUTH_TOKEN`:

```bash
curl https://api.anthropic.com/v1/user_profiles/uprof_01HV9Z/unlink \
  -H "authorization: Bearer $ANTHROPIC_AUTH_TOKEN" \
  -H "anthropic-version: 2026-10-21" \
  -H "anthropic-beta: user-profiles-search-2026-08-30" \
  -H "content-type: application/json" \
  -d '{"oauth_app_id": "clid_01ABcDeFgHiJkLmNoPqRsTuV"}'
```